Residents of an apartment building send a concierge agent questions all day: parcel room hours, guest parking, how to book the roof terrace. The developer has started writing a grading checklist for every reply and wonders whether that is necessary.

It is not. Claude Managed Agents offers two ways to start a session, which is one run of an agent. An outcome, a goal with a rubric that the harness grades and iterates against, is the default only when the job produces one checkable deliverable. A conversational kickoff fits interactive work, meaning a chat surface or a person steering the agent along the way, and any job that answers a stream of questions or requests. The concierge matches both descriptions, so it starts conversationally, with no outcome defined per answer.